`How Claude participates` controls when Claude Tag replies in a given Slack channel. The default is `Respond automatically`. Choosing `Only when @-mentioned` limits Claude Tag to replying in that channel when someone mentions it. The setting exists per channel, on the General tab of the channel's page; workspaces and the organization offer no such choice. Channel members can also change it by asking Claude Tag in Slack, unless `Channel member edits` is set to `Block`.